A law school clinic that is opening a new client intake, conducting the intake interview or writing up what a new client is facing has a dedicated skill for the job in Anthropic's anthropics/claude-for-legal repository on GitHub. That skill gives the intake a structure: templates for each practice area, spotting of issues that cross areas, flags for conflicts and a triage classification. It belongs to the legal-clinic plugin and is named client-intake. Its argument hint reads `"[optional: practice area hint]"`, and it is invoked as:

```
/legal-clinic:client-intake
```